**How long a one-turn reminder lasts across chained tool calls**

Picture Claude making three tool calls in sequence through the Claude API. The harness appends a turn-scoped reminder after the first result, Claude calls the second tool, and the harness returns that result. The reminder is already gone when Claude decides on the third call, although no human has spoken. Tool results travel in user-role messages, and one holding nothing except `tool_result` blocks is enough to clear it. That is how `"clear_at": "next_user_message"` works on a `role: "system"` message under beta `mid-conversation-system-clear-at-2026-08-21`.